**Timeline of a Claude Tag channel set-up request, and where it can fail**

A call to `POST /v1/organizations/claude_tag/slack_channels` in the beta Claude Tag API passes through stages, and the point of failure decides what is left behind.

**Stage 1: confirmation with Slack.** Ahead of set-up, Claude's Slack app verifies with Slack that the channel is in the workspace, is not archived and is visible to the app. Failing here returns 404.

**Stage 2: the channel is set up.** This is a step of its own, separate from applying `settings`, the channel's Claude Tag settings.

**Stage 3: `settings` is applied.** If this step is refused, the refusal becomes the response. The channel stays set up with every setting unset, and `details.slack_channel_id` in the error gives its identifier.

Three error codes describe trouble after stage 2:

- `slack_channel_set_up_settings_refused`, HTTP 400. The request set the channel up, and `settings` was refused afterward. The channel is still set up, with all settings unset.
- `slack_channel_set_up_environment_not_found`, HTTP 404. The value of `settings.environment_id` names no Environment within the organization's reach, and the channel had been set up by that point. It stays set up with every setting unset, and the `slack_channel_id` in the details begins with `slch_`.
- `slack_channel_set_up_settings_conflict`, HTTP 409. Once the request had set the channel up, something else changed it or removed it. None of `settings` was stored.

A 404 can therefore arrive at two different moments: at stage 1, before the channel is set up, or at stage 3, when the channel already is.